A satellite imagery startup has a PHP admin panel with a toggle for whether Claude may only read a GitHub repository or also write to it. Flipping the toggle submits just the list that gains the repository, and the request fails in both directions.

A Bundle in the Claude Tag API (beta, for Claude Enterprise organizations only) has two repository lists, and changing an access level takes both in one request:

* `repositories` is the write access list (C#, Go: `Repositories`).
* `read_only_repositories` is the read-only list (Java, PHP: `readOnlyRepositories`; C#, Go: `ReadOnlyRepositories`).

Sending `repositories` alone returns `repository_read_only` when an added entry covers a repository that's read-only in the Bundle. Sending `read_only_repositories` alone returns `repository_writable` when an added entry names one with write access. Each has status `400`. The PHP panel should submit `repositories` and `readOnlyRepositories` together on every toggle.